**Q: Pointing a Claude apps gateway at Amazon Bedrock or Google Cloud's Agent Platform. Any model-specific data conditions I should know about?**

There are two, and they apply to these upstreams (the model providers that the gateway forwards Claude Code requests to). First, on Google Cloud's Agent Platform, some Claude models require you to turn on sharing prompts and responses with Anthropic. Second, on both Agent Platform and Amazon Bedrock, Covered Models, such as Claude Fable and Mythos models, require at least 30 days of data retention by default. So the handling of prompts behind a Claude apps gateway depends on the combination of upstream and model, and not only on the cloud provider you picked.